`IZoomVideoSDKChatHelper`, `IZoomVideoSDKUserHelper` and `IZoomVideoSDKCmdChannel` are three core helpers of the Zoom Video SDK for Windows, covering chat messages, user management and commands. The partner-built Zoom plugin in anthropics/knowledge-work-plugins lists two methods for chat, four for users and two for the command channel.

```
IZoomVideoSDKChatHelper
  sendChatToAll(message)
  sendChatToUser(user, message)
IZoomVideoSDKUserHelper
  removeUser(user)
  makeHost(user)
  makeManager(user)
  changeName(user, name)
IZoomVideoSDKCmdChannel
  sendCommand(user, cmd)
  sendCommandToAll(cmd)
```